About ten seconds after each start, NVIDIA OpenShell reloads its settings and closes open connections. In the OpenShell quickstart for Claude Managed Agents this appears twice: as one `stream disconnected; reconnecting` warning from the worker, and as a `DENIED ... L7 tunnel closed ... because policy changed` log entry. The warning is expected, and the entry is no refusal. The rest of a good run shows `(creating)`, a `dispatched tool` line for each tool call, and, about a minute after the calls end, `session idle after end_turn; stopping` as `on-work.sh` stops the sandbox. These session lines print in the `start.sh` terminal.